The end of the turn is the moment that outcome handling waits for in Claude Managed Agents (beta) when a session has async tools. Evaluation of an outcome is held until then, and an outcome defined during the `running` status is held just as long. The status `requires_action` is stricter, answering the same attempt with a 400 error. The event involved in both cases is `user.define_outcome`.